Marta is assembling an onboarding page for new hires who will connect company systems to AI applications, and she wants one reference link per language. She guessed addresses beginning with "typescript" and "python", then stalled when she reached Swift.

The official Model Context Protocol (MCP) SDKs, which build MCP servers and clients, have these documentation sites:

```
ts.sdk.modelcontextprotocol.io       TypeScript
py.sdk.modelcontextprotocol.io       Python
csharp.sdk.modelcontextprotocol.io   C#
go.sdk.modelcontextprotocol.io       Go
rust.sdk.modelcontextprotocol.io     Rust
ruby.sdk.modelcontextprotocol.io     Ruby
java.sdk.modelcontextprotocol.io     Java
php.sdk.modelcontextprotocol.io      PHP
kotlin.sdk.modelcontextprotocol.io   Kotlin
```

TypeScript and Python use the short prefixes `ts` and `py`, so her guesses need correcting. Swift is the exception: it is listed with only its GitHub repository, so Marta should link github.com/modelcontextprotocol/swift-sdk for that language. The SDK page for a chosen language is the place to find installation instructions, documentation, and examples.